**Claude Code started misbehaving after I changed my setup. I assume `--bare` and `--safe-mode` do the same thing for debugging?**

They differ. The `--safe-mode` flag starts Claude Code with your customizations disabled so that you can troubleshoot a broken configuration:

```bash
claude --safe-mode
```

What separates it from `--bare` is that authentication, model selection, built-in tools, and permissions keep working normally in safe mode. It also helps when you want to check whether one of your customizations is what triggers automatic model fallback.

Two details matter while you debug. Some managed configuration stays on in safe mode, so not everything is switched off. The flag also sets `CLAUDE_CODE_SAFE_MODE`.